# Organizations in Claude for Government

An agency's Claude for Government deployment, called its tenant, is divided into organizations. An **organization** is a workspace with four things of its own: a set of users, a set of seats, spend caps and product settings. Sign-in and provisioning work differently, because all organizations share the tenant's sign-in and provisioning setup.

Two relationships define how organizations fit into the tenant.

**Users and organizations.** A user never belongs to more than one organization at a time. If an agency has one organization for its legal office and another for its research office, an employee is in one of them, not both.

**Organizations and billing accounts.** A **billing account** is the pool of credits and seats that funds an organization. Every organization is linked to exactly one billing account. The reverse is looser, since several organizations can share the same account.

Tenant administrators, the people who create and oversee the organizations in their agency's deployment, work from the **Organizations** page. There they can:

- see every organization in the tenant
- open an organization's admin view
- add an organization and get it ready for people
- copy user email addresses

One task that seems to belong on this page is handled elsewhere. The Organizations page does not control which organization a user joins. A tenant administrator sets that with the routing rules on the **Identity and access** page.